**The dates attached to Claude Mythos 5.1**

Three points on the calendar describe Claude Mythos 5.1, and each answers a different question.

June 2026 concerns what the model knows. It is the reliable knowledge cutoff, meaning the date through which the model's knowledge is most extensive and dependable, and it is also the training data cutoff. Other Claude models differ on this point. Claude Haiku 5.5 shares the June 2026 knowledge cutoff, whereas Claude Opus 5.6 and Claude Sonnet 5.6 extend to October 2026. A higher price therefore does not imply more recent knowledge: Claude Opus 5.6 costs $4 / $20 per million input / output tokens and Claude Sonnet 5.6 costs $2 / $10, both below the $10 / $50 of Claude Mythos 5.1.

September 1, 2026 is the day the model was released. It falls after the June cutoff, so the release date should not be read as a measure of the model's knowledge.

September 1, 2027 concerns retirement. Claude Mythos 5.1 will not be retired sooner than that day, one year after release. Its status is Active (verification required); the qualifier reflects that only organizations verified through Anthropic's verification programs can use it.

Being active is different from being current. The current Mythos model is Claude Mythos 5.2. A team running Claude Mythos 5.1 can consult the migration guide, which explains what changes on the move to Claude Mythos 5.2, and schedule that move against the earliest retirement date.